**Q: Can I give a Claude Code hook matcher a JSON list of tool names? I tried, and now several of my hooks have vanished.**

No. A hook's `matcher` has to be one string, so write `"Edit|Write"` instead of an array. With an array value, the hook doesn't appear in `/hooks`, and Claude Code reports the entry as an invalid setting, both when an interactive session starts and in the output of `claude doctor`.

The location of the array probably explains why other hooks went missing. When it sits under `PreToolUse`, `PermissionRequest`, or `PreSkillShellCommand`, none of the other hooks in that same file load either. Change the array to a string and look at `/hooks` again.